**A busy customer who costs you nothing**

Heavy traffic from a Linked billing customer can show zero cost to you, because a request that the customer pays for contributes nothing to your own spend while keeping its list price on record. A request that your organization pays for records both its cost, measured like **Your spend** in the Claude Console, and its list price. On the Usage and Cost Analytics API cost endpoint, your cost is `amount` (0 when the customer pays) and the list price is `list_amount`. Claude Platform OAuth is a Beta Service.